**The `order` parameter of Get Plugin Usage**

`order` controls sort direction on `GET /v1/organizations/analytics/plugins`, a beta Claude API endpoint, and is either `asc` or `desc`. It applies to the field named in `order_by`, or to the default sort field `plugin_name` when `order_by` is left out. Its default is `asc` for the endpoint's sort column and `desc` when `order_by` names a metric, which yields a top-N ranking. Sending `order` without `order_by` returns 400 if the request has `group_by[]` or a filter on `product`, `rbac_group_id` or `user_id`.

```
?order_by=install_count&order=asc
```